**The `title` and `citations` fields of a document block**

In the Claude API, `title` and `citations` are the two fields you add to a document block to enable citations, the feature that links Claude's statements to passages in your documents. The `title` field gives the document a readable name. The `citations` field, set to `{"enabled": True}` in Python, tells Claude to track where it finds information. Both sit in the block next to `type` and `source`:

```python
"title": "earth.pdf",
"citations": { "enabled": True }
```